To get an identity token into a Python meeting-notes summarizer, a developer planned to shell out to a script and parse its output. A library call does the job for a workload on Idira Secure Workload Access (SWA).

For Workload Identity Federation with the Claude API, the Anthropic Python SDK accepts a token provider: a function that returns the JWT-SVID, SWA's short-lived identity token. Install the third-party package with `pip install spiffe`, then write:

```python
from spiffe import JwtSource

jwt_source = JwtSource()


def fetch_jwt_svid() -> str:
    svid = jwt_source.fetch_svid(audience={"https://api.anthropic.com"})
    return svid.token
```

`JwtSource()` connects to the SWA Agent socket named in the `SPIFFE_ENDPOINT_SOCKET` environment variable. The curly braces matter, because `audience` takes a set of strings. The function returns the `token` attribute and is passed to `WorkloadIdentityCredentials` as `identity_token_provider`.